Omitting `version` for an Agent Skill in a Claude API request makes that request use the latest version of the Skill. In production this default carries a risk. Skills uploaded through the Skills API are scoped to the workspace, and a new version uploaded by anyone in that workspace immediately changes what production agents run. For that reason, production requests should pin every Skill to a specific version.